**`content_scan`: `null` or one scan record (Claude Enterprise Plugins API)**

`content_scan` takes one of two forms on a plugin object in the Claude Enterprise Plugins API. It is `null` if the served version, meaning the version members receive, has never been scanned. In every other case it is an object with three fields, `status`, `assessment`, and `reason`, and that object covers a single scan. A version can have several scans. The API then picks the newest completed one, if any exists, and keeps reporting it even when a later scan is `processing` or `errored`.